A finance partner receives a usage forecast from an engineer who is trying out an agent migration exercise. He asks whether it covers everything and why it shows no dollar amount.

The forecast comes from the support-desk example in the GitHub repository anthropics/single-agent-loop-kit, where Claude Code gives a token estimate before the paid eval run and asks whether it is okay to spend that. The runbook states two limits. The estimates count tokens for the eval runs only, so they leave out Claude Code's own usage while it reads and edits. They are also not turned into money, since prices differ by model.

The engineer therefore tells him that the figure is a token count for the eval runs alone, and that Claude Code's reading and editing come on top of it.